Shell commands and file editing inside Anthropic's sandboxed container do not each need their own entry in a Claude API request. A developer who wants Claude to view a CSV file, edit it and then run a command against it declares only the code execution tool:

```json
{"type": "code_execution_20260120", "name": "code_execution"}
```

From that declaration Claude automatically has a way to create, view and edit files, named `text_editor_code_execution`, and a way to run shell commands, named `bash_code_execution`.